# How to send a task budget on the Claude API with the Python SDK

Task budgets, a beta feature, give Claude an advisory token allowance for a whole agentic loop. Follow these steps on the Claude API.

**1. Pick a supported model.** On the Claude API, the Messages API accepts task budgets for Claude Fable 5.2, Claude Mythos 5.2, Claude Fable 5.1, Claude Mythos 5.1, Claude Fable 5, Claude Mythos 5, Claude Mythos Preview, Claude Opus 5.6, Claude Opus 5.5, Claude Opus 5, Claude Opus 4.8, Claude Opus 4.7, Claude Sonnet 5.6, Claude Sonnet 5.5 and Claude Haiku 5.5. Claude Mythos Preview deserves a note: the Claude API is the one platform where it is listed for this feature.

**2. Opt in to the beta.** Pass `task-budgets-2026-03-13` in `betas`. Task budgets require this header.

**3. Set the budget.** Put `task_budget` inside `output_config`.

```python
client = anthropic.Anthropic()

with client.beta.messages.stream(
    model="claude-opus-5-6",
    max_tokens=128000,
    output_config={
        "task_budget": {"type": "tokens", "total": 64000},
    },
    messages=[
        {"role": "user", "content": "Review the codebase and propose a refactor plan."}
    ],
    betas=["task-budgets-2026-03-13"],
) as stream:
    response = stream.get_final_message()

print(response.usage)
```

**4. Keep a hard ceiling.** The 64,000 tokens here are a target for Claude Opus 5.6 to pace against. The API will not halt the model once they are spent, so `max_tokens` remains the enforced cap on each request.